**The `name` parameter of Create Workspace**

`name` gives a new Workspace its name in the Claude API's Create Workspace request, `POST /v1/organizations/workspaces`. It is a string with a minimum length of 1 character and a maximum of 255, and no other body parameter is required. The five remaining parameters are optional: `data_residency`, `display_color`, `external_key_id`, `tags` and `user_profile_id`. A request can combine `name` with any of them, as in this body:

```json
{
  "name": "Workspace Name",
  "display_color": "#6C5BB9"
}
```